**Q: I plan to nest my plugin's commands in subfolders like `commands/ci/` and `commands/deployment/`. Claude Code will find them on its own, won't it?**

It won't. The component-patterns reference in the plugin-structure skill of Anthropic's plugin-dev plugin notes that "Claude Code doesn't support nested command discovery automatically." Each subdirectory has to be listed as a custom path in the manifest's `commands` array:

```json
{
  "commands": [
    "./commands/ci",
    "./commands/deployment",
    "./commands/management"
  ]
}
```

The reference calls this nested layout a hierarchical structure and recommends it for plugins with 20+ commands, multi-level categorization or complex workflows. In its example, `ci/` holds `build.md`, `test.md` and `lint.md`, while `deployment/` holds `staging.md` and `production.md`. The stated advantages are maximum organization, clear boundaries and a scalable structure.